**`ToolResultBlockParam.Status.RUNNING` in the Claude Java SDK**

`ToolResultBlockParam.Status.RUNNING` is passed to `.status(...)` on `ToolResultBlockParam.builder()` to say that a tool call has started and its final result comes later. This is how Java code uses async tools on the Messages API. The same loop declares the wait tool through `ToolUnion.ofWaitTool20261101` and gets a client with 10 retries from `AnthropicOkHttpClient.builder()`. The wait limit is written as `600L`.

```java
AnthropicOkHttpClient.builder().fromEnv().maxRetries(10).build()

ToolUnion.ofWaitTool20261101(WaitTool20261101.builder().maxWaitSeconds(600L).build())

// on ToolResultBlockParam.builder():
.status(ToolResultBlockParam.Status.RUNNING)
```